Gareth built a field-service agent on the Claude API and loaded everything into the opening prompt: a full equipment manual, a written recap of the tools, and every tool schema. Most jobs touch only a sliver of it.

The strategy that fits is progressive disclosure, a form of input token management. The model gets only essential context upfront, and everything else stays within reach in case it matters, much as one briefs a colleague with just enough for the decision at hand. Gareth could move the manual behind a lookup tool that Claude calls when it needs a section.

This differs from prompt caching. Caching makes repeated tokens cheap, while progressive disclosure avoids sending unneeded tokens at all. A lookup costs a tool turn, so a manual that most calls consult is cheaper in the cached system prompt.